**Q: A vendor handed us a token for their Claude Code routine, and our agent fires it when a build finishes. If we trust their organization, does the request go through from a `limited` sandbox?**

Trust doesn't change the result. For a request that triggers a Claude Code routine from a `limited` cloud sandbox in Claude Managed Agents (beta), the routine's token is what counts as the key. The vendor's token belongs to another organization, so the request returns 403 whether or not you trust that organization. The error reaches sandboxes in stages from December 14, 2026, and the trigger may keep working until it reaches yours. Send the request from outside the sandbox.